A mobile game studio keeps its player-support agents in separate staging and production workspaces on the Claude API. To deploy to production, a developer swaps the workspace ID in the Terraform configuration while still using the staging credential. Terraform stops.

In the Anthropic Terraform provider (`anthropics/anthropic`, in beta), `workspace_id` is optional on the Claude API and does not select the workspace. The credential does that, and the provider stops when `workspace_id` names a different workspace from the credential's. To reach production, the developer switches to a credential for the production workspace, then either sets `workspace_id` to match or leaves it out.

One exception exists from provider 0.2.0: an API key, other than an Admin API key, that isn't scoped to a workspace acts in the one `workspace_id` names.